Tool use requests on the Claude API are priced the same way as regular API requests, according to the evaluation answers in the Claude Cookbook guide "Retrieval augmented generation" (July 2, 2024). The difference lies in the token count. Four sources add tokens: the `tools` parameter, tool use content blocks, tool result content blocks and a special system prompt. These extra tokens are added to the normal input and output tokens, and the combined amount determines the total cost of the request.